Some jobs in Claude Code agent view need no session at all, because a small set of commands is handled by the view directly. Signing in again without attaching to a session is `/login`, and signing out is `/logout`. Setting what upcoming dispatched sessions start with is done by `/model`, and from Claude Code v2.1.299 also by `/effort` and `/fast`. Browsing past sessions to bring one back takes `/resume` with nothing after it. Closing the view is `/quit` or `/exit`. Type them in the input at the bottom of the `claude agents` screen, which is a research preview.